**Questions and answers on the look of a comps-analysis sheet**

The answers below describe the comps-analysis skill in Anthropic's anthropics/financial-services repository, which instructs Claude on building comparable company analyses. Its font and color conventions are suggestions that user preferences and uploaded templates override.

**What font does a default sheet use?** It uses Times New Roman. Data cells are set at 11pt and headers at 12pt, while section headers, company names and statistic labels appear in bold.

**Why does the sheet have so few colors?** The skill asks for a restrained palette of 3-4 colors in total: dark blue, light blue, light grey and white. Greens, oranges, reds and multiple accent colors are excluded unless the user's template says otherwise. Section headers fill the whole row with `#1F4E79` or navy `#17365D` behind white bold text. Column headers sit on `#D9E1F2` or a similar pale blue in centered black bold text, and statistics rows use `#F2F2F2` with black text and labels aligned left.

**What does blue text in a data row mean?** On the white company rows, blue marks a hardcoded input and black marks a formula.

**Why is there an empty row above the statistics?** One blank row separates the company data from the statistics visually. Claude is told not to add a header row labeled "SECTOR STATISTICS" or "VALUATION STATISTICS".

**Why do the statistics include 75th and 25th percentiles?** According to the skill, quartiles show how values are distributed rather than giving only an average. The 75th percentile of a valuation multiple indicates the level at which "premium" companies trade.